**Nathan Baschez on Writing Tools and AI Editors**

Nathan Baschez, founder and CEO of the AI-powered writing platform Lex, set out his views on writing and AI in Anthropic's case study of his company. They concern two shortages, one of tools and one of editors.

The shortage of tools was his starting point. Baschez saw a gap in the market, arguing that the tools writers and editors use "aren't nearly as good as those used by programmers and designers." His goal was a platform for writing that could rival industry-standard creative tools like Adobe Photoshop.

The shortage of editors was something he believed AI had changed. Very few people had access to a good editor before AI, he said, whereas now anyone can get high-quality writing assistance instantly. He used the same image for Claude, the model Lex adopted, calling it "like a sage editor." He considered its output more natural and human-like, with a tone and personality that give its answers "a smarter, more human vibe" and feel "less bullet point-y and less robot-generated." The case study does not identify the Claude version behind this impression.

Baschez saw two effects of AI on writers. It can help people agonize less and finish work faster, and it can also push them to think more deeply about their content. He closed with a prediction: "By facilitating fluid revisions and offering diverse perspectives, Claude will ultimately help create better writing for everyone."